The ip-legal plugin's `invention-intake` skill, found in Anthropic's claude-for-legal repository, tells Claude never to conclude that an invention is "patentable." Its screen of an invention disclosure can reach only three findings: the invention passes the initial screen and warrants a prior-art search and registered-practitioner review, it needs more information, or it hits a disqualifier. Where a point is uncertain, the instruction is to flag it and let a registered patent attorney or agent decide.